After every sales call, Ben means to log his notes. He rarely does, so the customer records at his commercial roofing business are weeks behind, and last month a promising deal went cold without anyone noticing.

The `crm-autopilot` skill in the Claude Small Business plugin handles this chore. A skill is a set of instructions for a specific task. This one keeps a CRM (the system that tracks customers and deals) up to date from emails, calls and meetings, and it flags deals that have gone quiet. Its default tools include HubSpot, Salesforce, Zoho CRM, Gmail, Google Calendar and Zoom.

Ben needs a Pro, Max, Ultra, Team or Enterprise plan. Once the plugin is added and his tools are connected, he types `/` in the chat bar to choose the skill, or describes the job and lets Claude pick it.